# Worked example: tracing an unexpected edit in Claude Code

A developer using Claude Code's classic renderer has sent several prompts, three of which led Claude to edit files. A settings change looks unfamiliar, and she wants to know where it came from.

She has forgotten the file's name and doesn't want that detour recorded in the conversation history, so she asks a side question:

```
/btw what was the name of that config file again?
```

With the name in hand, she dismisses the answer and runs `/diff`. The diff dialog opens above the prompt as a bordered block, showing each changed file next to its added and removed line counts. She has never chosen a comparison in the fullscreen diff panel for this repository, so the dialog compares against `HEAD`. Had she chosen one, the dialog would follow her latest choice.

Because Claude has edited files, a `source` picker is present above the file list. It offers `T1`, `T2` and `T3`, one turn view for each prompt that produced edits. Prompts that led to no file edits have no entry. She opens `T2`, which is limited to that turn's edits, and finds the config file there.

Now she wants Claude to reconsider the change with the diff in front of it. The `ask` button belongs to the `Current` view, so she selects `Current` and is back on the working tree. She opens the config file's diff, presses Tab repeatedly until `ask` is highlighted, and presses Enter. The diff is attached to her next prompt, in which she asks Claude to explain whether the setting is still needed.